A restaurant owner's nephew set up an agent for her, and she is puzzled: on Monday she told it about a new supplier, yet in Tuesday's fresh conversation it knew nothing of it. She asks whether something broke. According to the Code with Claude 2026 workshop "Agents that remember," this is how Claude Managed Agents sessions behave when no memory store is attached. Sessions are isolated by design, so each one is a silo, and whatever the agent is told in one session is gone in the next. The workshop calls this state the "goldfish" baseline. Its first remedy is a memory store, a persistent store the agent can read from and write to across sessions.